**Exercises with answers: Spend Limits API calls in Python**

These exercises assume a Claude Enterprise organization billed in USD, an Enterprise Admin API key, and the Python SDK with `client = anthropic.Anthropic()`. The Spend Limits API is not offered to Claude Console organizations.

**1. What cap does this call set, and what comes back?**

```python
client.beta.organization.spend_limits.set(
    scope={"type": "user", "user_id": "user_01AbCdEfGh"}, amount="75000"
)
```

It gives that one member a $750.00 override, because `amount` is a string of cents. The `spend_limit` object in the response has `id`, `created_at`, `updated_at`, `scope`, `amount`, `currency`, and `period`, which is `"monthly"`.

**2. A key holds only `read:spend_limits`. Can it fetch members' requests for a higher limit?**

Yes, both the list call and the single-request call need only that scope.

```python
increase_requests = client.beta.organization.spend_limits.increase_requests

for increase_request in increase_requests.list(status=["pending"], limit=50):
    print(increase_request.id)

one = increase_requests.retrieve("slir_01AbCdEfGhIjKlMnOpQrSt")
```

**3. How many calls does it take to grant a pending request and raise the requester's limit?**

One call does both. `POST /v1/organizations/spend_limit_increase_requests/{id}/approve` writes the per-user limit at the supplied `amount` and changes the status to `approved`. The key from exercise 2 cannot make this call, since it requires `write:spend_limits`.

**4. `spend_limits.retrieve("spl_...")` returns a null `amount`, and a script prints "unlimited". Is that correct?**

The label claims too much. On a configured row, meaning a stored limit fetched by ID, null shows only that no numeric limit is set, so `spend_limit.amount or "none"` is the safer output. The member's effective row, from `GET /v1/organizations/spend_limits/effective`, is what separates unlimited from included-usage-only.